**`Box` props to avoid around `await next(e)` before Claude Code v2.1.323**

A `Box` that held the result of `await next(e)` was how a mod kept later mods' drawings in the band above the prompt on Claude Code releases before v2.1.323. For the tree to stay valid, neither that `Box` nor any `Box` around it could have one of these props: `width`, `height`, `minWidth`, `minHeight`, `position`, `top`, `left`, `right`, `bottom`, `display` or `overflow`. The rule applied on those releases, where all mods shared one drawing in the band.